**Who turned off a telemetry destination**

A Claude API telemetry destination, the OpenTelemetry endpoint registered for an organization's spans, can be disabled either through an update or by the API itself. An update that sets `state` to `disabled` is recorded as `caller`. When the API made the decision, the recorded cause is `sustained_failure`, `invalid_address` or `redirect`. Callers can read this record but can't write it. It is found on the disabled destination as the `type` of `state.reason`.